A freelance developer who looks after a furniture maker's sales tools wants a quick way to tell whether the client's HubSpot account holds any data. She spots a true-or-false value in the user details that seems to answer the question.

The `crm-autopilot` skill in Anthropic's small-business plugin warns against that shortcut. Its gotchas reference says not to use the `onboarded` flag from `get_user_details` to test whether a HubSpot portal is empty. The flag says only whether HubSpot's guided setup ran, not whether there is data, so a portal full of contacts can still report:

```
onboarded: false
```

Read as an emptiness test, that value would make a populated portal look brand new. The skill instead tells Claude to check the counts first, in its Step 3, since a brand-new portal returns zero contacts and zero deals.